**Q: How can I see what my MCP server's prompt actually produces without building a client app first?**

Use the MCP Inspector, which can test a server's prompts directly. Go to its Prompts section, select the prompt to check, and fill in any required parameters. The Inspector then displays the generated messages that would be sent to Claude. As an example, selecting a prompt named "format" and entering `outlook.pdf` for its `doc_id` parameter gives a Get Prompt result showing what the server returns, which for that prompt is one message with the role "user".